**How to set up development, staging and production workspaces on Claude Platform**

Suppose experiments and live traffic currently share one place in your Claude Platform organization. Workspaces, which separate API usage while billing and administration stay centralized, can keep them apart.

**1. Confirm that environment is the right split.** Consider billing, access control and usage tracking before creating anything. Environment separation is one of three common patterns. Splitting by team or department suits cost allocation and access control, and splitting by project or product suits tracking usage and costs individually.

**2. Check where you run Claude.** Workspace roles and API keys work differently on Claude Models on Google Cloud (Anthropic managed) and on Claude Platform on AWS. If your plan also isolates teams through roles and keys, for instance developer access for engineering or limited access for a support team's customer tools, learn how access works on those platforms before you finalize it.

**3. Name each workspace for its purpose.** "Dev - Internal Tools" and "Production - Customer Chatbot" show the pattern: environment first, then function.

**4. Match limits to the job.**

| Workspace | Used for | Limits |
| --- | --- | --- |
| Development | Testing and experimentation | Lower rate limits |
| Staging | Pre-production testing | Production-like limits |
| Production | Live traffic | Full rate limits, with monitoring |

Rate limits are set in the Claude Console on the Rate limits page: pick the workspace from the **Workspace** dropdown menu and click **Edit** next to a model. A workspace with no limits set matches the organization's limits, so the lower development limit has to be configured. Organization-wide limits always apply, even when workspace limits add up to more.